A technical writer is drafting an internal reference card for analysts who work with assessments, system records and risk entries. He needs the exact tool names from the privacy add-on for Claude, plus any route for sending comments about the product.

The DataGrail plugin's listing in the Claude marketplace gives seven tools for assessments, inventory and risk:

- `search_assessment_templates`
- `search_assessments`
- `get_assessment_context`
- `search_inventory`
- `search_risks`
- `search_processing_activities`
- `add_system`

Five of the seven start with `search_`, one starts with `get_`, and `add_system` is the only tool among the plugin's 24 that starts with `add_`. Three of them mention assessments by name.

For comments about the product, the listing includes a separate tool, `submit_product_feedback`. The writer places it on its own line at the bottom of the card, under the DataGrail heading.